Hana designs the interface for a recipe-planning app that runs on an agent. She needs to know how much room to leave on the card where Claude asks the cook about preferences, and whether it might have to hold ten questions or a long scrolling list of choices.

The Claude Agent SDK sets fixed bounds. Each call to `AskUserQuestion`, the tool through which Claude asks clarifying questions, supports 1-4 questions, and each question has 2-4 options. Hana's card therefore never gets more than four questions from one call, nor more than four of Claude's options under any one of them.

If her app adds an "Other" choice for typed answers, it is displayed after Claude's options, so she leaves space for it too. A form that goes beyond this multiple-choice format is a job for a custom tool.